The Twilio plugin for Claude is not limited to messaging, calls, voice AI agents and user verification. After describing those main topics, its listing on the Claude marketplace adds five more Twilio subjects in one line: "Also covers Lookup, phone numbers, Flex, TaskRouter and Studio." The plugin uses Twilio's docs and API specs and is available inside Claude and Claude Code.